After an hour explaining his game's inventory system to Claude Code, Felix thinks of a second job that needs the same background. His habit is to open another terminal and explain everything again.

`/fork [prompt]` copies the current conversation into a new background session while he keeps working in the original. With a prompt, the copy begins on it immediately:

```
/fork write unit tests for the inventory module
```

Typed alone, `/fork` makes a copy that waits in agent view for its first prompt. When agent view is turned off, the command behaves differently and starts a forked subagent instead. Except when the copy edits in place, Claude Code v2.1.221 or later also instructs it to create its own worktree before making code changes.